**I wanted to lift the restriction on my Managed Agents web tool, so I sent `"allowed_domains": []`. I thought an empty list meant "no limits", but I got a 400. Why?**

Claude Managed Agents does not accept empty domain lists, for `allowed_domains` or for `blocked_domains`. The response is a 400 `invalid_request_error` with text such as `allowed_domains: Empty list of domains is ambiguous. Provide at least one domain or null.`

To leave `web_search` or `web_fetch` without a per-tool restriction, either drop the field from the config entry or set it to `null`. Both of these JSON entries do that:

```json
{"name": "web_search"}
```

```json
{"name": "web_search", "allowed_domains": null}
```

If your code builds the list dynamically, convert an empty result to `null` before sending it.